**Keeping the wheel but ignoring clicks in fullscreen Claude Code**

Some people want touchpad and wheel scrolling in Claude Code's research-preview fullscreen rendering without the app reacting to left clicks, drags, or hovering. That middle ground leaves mouse capture on, which means a native selection still needs the terminal's modifier key (`Shift` in most terminals) held during the drag. Pasting by right-click or middle-click keeps working wherever the terminal supports it. Set `CLAUDE_CODE_DISABLE_MOUSE_CLICKS=1` to get this behavior. With both it and `CLAUDE_CODE_DISABLE_MOUSE` set, the latter wins, and mouse capture, including wheel scrolling, is off.